A production supervisor's shop-floor tool has no connector, usable API or database access, and a colleague suggests either an automation service or a bot that clicks through the screens. The `custom-connector` skill in Anthropic's Claude for Manufacturing plugin treats these as Tiers 5 and 6 of its seven-tier access ladder. Tier 5, a Zapier or iPaaS bridge, is polled, so data arrives within minutes. It is cheap to build and is maintained by Zapier and the builder. It is limited to the triggers and actions that are exposed, carries a per-task cost, and puts another vendor in the data path. Tier 6, screen-level automation (RPA), has varying freshness and a high build cost, and the builder has to maintain it constantly. It is fragile and often prohibited by vendor terms, so at that rung the skill produces a recommendation against it.